**Chat works, but the internal tool server gets no token**

Devraj administers Claude Desktop on 3P for a hardware design team. He set up a script that hands the app a fresh token for the model provider, and conversations work. He then deployed the team's parts-lookup MCP server through `managedMcpServers` and assumed the same script would authenticate it as well. It doesn't.

The script he configured is a credential helper, an executable named in the `inferenceCredentialHelper` key that prints an inference token to stdout. That key supplies credentials for the inference connection only.

An MCP server deployed through `managedMcpServers` has a separate mechanism for short-lived credentials, the per-server `headersHelper` key. Devraj leaves `inferenceCredentialHelper` in place for the inference provider and sets `headersHelper` on the parts-lookup server. Because that key is per server, another managed server needing such credentials gets its own `headersHelper`.